**`type` and ID prefixes in the Workspace object (Claude API)**

The `type` field of the Workspace object is `"workspace"` in the example response of the Claude API's Update Workspace endpoint (`POST /v1/organizations/workspaces/{workspace_id}`). Three ID fields in that example each begin with a prefix: `id` with `wrkspc_`, `external_key_id` with `ekey_`, and `user_profile_id` with `uprof_`.

```json
{
  "id": "wrkspc_01AbCdEfGhJkLmNpQrStUvWx",
  "external_key_id": "ekey_01SDCCSbTxrXDpWc1phhtcfK",
  "type": "workspace",
  "user_profile_id": "uprof_01SDCCSbTxrXDpWc1phhtcfK"
}
```

This excerpt omits the other fields. On Claude Platform on AWS, the `external_key_id` value for an AWS KMS key is the key's ARN.